**Is Haiku left out when you offer Enterprise Frontier Safeguards to customers? I figured it was only for the most capable models.**

Haiku is included on the Claude API and Claude Models on Google Cloud (Anthropic managed). Both platforms support Claude Haiku 5.5 and Claude Haiku 4.5 for Enterprise Frontier Safeguards (EFS) on customer traffic, the feature that lets a company serving Claude keep eligible customers' safety data in a bucket held by the company or the customer. Those two Haiku versions are supported through the Messages API with Beta status. The picture differs on Amazon Bedrock (bedrock-runtime) and Claude Models on Google Cloud (Google managed), which list only Fable models and no Haiku model.